**Phase 2 (Interview) of `oncall-setup`**

Phase 2, called Interview, is the stage of the `oncall-setup` skill in Anthropic's oncall-kit that fills the policy blanks which cannot be mined from incident history. Claude asks only eight blocks, one at a time, offering mined suggestions where it has them: paging criteria, severity norms, escalation owners, deploy windows, escalation timeout and fallback alerting, alert-rule format and install mode, the read-only guarantee, and lifecycle windows and standing reports.